**What TTL do Compliance Access Keys have? I want a calendar reminder before ours lapses.**

There's no lapse date to put on the calendar. A Compliance Access Key, the `sk-ant-api01-` key created in claude.ai for the Claude Compliance API, does not expire on its own, so retiring it means deleting it.

When you do, expect an immediate cutoff. Deleting a Compliance Access Key or a Console Admin API key (`sk-ant-admin01-`) takes effect on the next request, and there is no grace period. Any integration still holding the deleted key loses access at that point. If you want regular rotation, set your own schedule, and move the integration to a replacement key and verify it before deleting the old one.